**Q: I'm an hour into a good Claude Code conversation and I'd love to try a completely different design, but I'm nervous about wrecking the progress I've made. Is there a safe way to experiment?**

Branch the session. In Claude Code, branching makes a copy of the conversation so far and moves you into that copy, while the original stays intact. You can pursue the new design in the branch and return to the original conversation if it doesn't work out. Inside a session the command is `/branch`, with an optional name:

```text
/branch try-streaming-approach
```

Branching leaves you with two separate sessions. If what you want is to rewind to an earlier point within one session, Claude Code handles that through a different feature, checkpointing.